The OAuth Client ID Metadata Document, a JSON file whose HTTPS URL serves as a client's ID, is described in SEP-991 as a strict improvement over Dynamic Client Registration (DCR). That claim is scoped to the most common open-ecosystem use case in the Model Context Protocol. SEP-991, created on 2025-07-07, also says that the mechanism can be extended in the future to better support things like OS-level attestations and `jwks_uri` values. The proposal presents these as possible later extensions.